**Workers that can open the irrigation valves**

Only agronomists at a farming cooperative may change watering schedules. The co-op's developer put the workers that reach the irrigation controllers in one environment and the workers for crop reports in another, both in a single deployment of self-hosted Claude Managed Agents. Workers are the programs that take work from the server and run the agent's shell and file tools.

This layout leaves the controllers open to more people than he intended. Every caller with a role can run sessions in every environment of the deployment, with whatever network and files that environment's workers can reach. The server API key also reaches all environments.

Workers that reach systems meant for only some callers form a separate trust level, just as untrusted code does beside trusted code. He moves the irrigation workers into their own deployment, with its own database, server API key, and workers.